**A colleague says they attested, but the API shows nothing**

Both can be right. If the person chose Failed on any control, chose Completed on an automatic control, or attested to an information-only control, the Security posture endpoint of the Claude Compliance API leaves that attestation out and returns `null` in the control's `attestation` field. An audit therefore cannot treat the empty field as a finding that no one acted. Attestations of these withheld kinds are still recorded in the Activity Feed.